**Q: Can I use `$.ui.log` in my Claude Code mod to pass hints to Claude? I was hoping it would pick them up from the transcript.**

That won't work. `$.ui.log`, a method of the mods API that a hook receives as `$`, adds a dim line to the transcript, and Claude doesn't read that line. It suits notes for the person watching the session, such as which tool is about to run:

```javascript
on('tool.call', async ($, e, next) => {
  $.ui.log('Claude is about to use ' + e.tool)
  return next(e)
})
```

This produces a dim line such as `my-mod: Claude is about to use Bash`, where `my-mod` is your plugin's name. Text that a hook returns in `deny` when it refuses a tool call is different: Claude does read that.